claude-md-improver, a skill in the CLAUDE.md Management plugin (anthropics/claude-plugins-official), works through five phases: Discovery, Quality Assessment, Quality Report Output, Targeted Updates and Apply Updates. The skill is able to write to CLAUDE.md files, but two conditions come first. It instructs Claude, "ALWAYS output the quality report BEFORE making any updates," and it tells Claude to ask the user for confirmation after the report and before changing anything.